"Closest to production while still safe to run N times in a row" is the selection rule that the claude-api skill's build-eval workflow applies to how an eval runner invokes a Claude app. The runner is the script that passes each test input to the app. Of the available invocation options, the rule keeps those that tolerate repeated execution and takes the one that most resembles production. Calling the app's real entry point directly is one option. The others are the real production API with test or mock user IDs and a thin test-mode wrapper.